Two traits describe the kind of investor Anthropic says should apply. First, the firm is a venture capital investor in AI-native startups across stages. Second, it has portfolio companies that build on Claude already or are eager to start using it. Firms matching this description are the intended applicants for the Anthropic VC Partner Program.